**Don't stage the HTTPS switch over two days**

Updating your identity provider one day and your server the next would leave all of that provider's callers refused in between. Self-hosted Claude Managed Agents accepts none of a provider's tokens while the issuer they name differs from the configured address. When an upgrade from 0.17.0 or earlier requires HTTPS, schedule both edits as a single change: the provider's `iss` claim and the running release's `issuer_url`. The last step is copying that same `issuer_url` to the settings of the new release.